An online bike shop is upgrading its support assistant on Amazon Bedrock to Claude Sonnet 5.6, with Claude Opus 5.6 for difficult repair questions. The developer wonders which Bedrock endpoint to call and whether everything Bedrock advertises will carry over.

On Bedrock, Claude Opus 5.6 and Claude Sonnet 5.6 are available only on the `bedrock-runtime` endpoint, unless Anthropic's docs later add Mantle for them. The limitations of `bedrock-runtime` therefore determine what these two models support there, whatever Bedrock's general availability says.

The steps are to target `bedrock-runtime` and check that endpoint's documentation page for the features it lacks. One limit to plan for is caching: top-level `cache_control`, which enables automatic prompt caching, returns a 400 on `bedrock-runtime`, so the assistant needs explicit cache breakpoints.